**The life of a tool call on Claude Platform**

A tool is a function that an application lets Claude call. Each call passes through several stages, and Claude Platform treats each stage as its own topic.

The first stage happens before any request is sent. The developer defines the tools, which means specifying a schema for each one and writing a description that is effective. Tool definition also covers control over when Claude calls the tools.

The second stage concerns the inputs that Claude produces for a tool. When those inputs must comply with a JSON Schema, strict tool use is the feature that enforces compliance.

The third stage concerns how many calls are in play. Claude can make parallel tool calls, and parallel tool use lets the developer enable them or disable them.

The fourth stage is handling. The application parses the `tool_use` blocks in Claude's response, runs the matching functions, and formats `tool_result` responses to send back. Errors are handled with `is_error`.

Repeating the request, the tool execution and the return of results forms the agentic loop, and something has to drive it. With the Messages API, the SDK tool runner, which is in beta, can do so on the developer's behalf, along with error wrapping and type safety. A manual loop is the better choice when the application needs human-in-the-loop approval, custom logging or conditional execution. With Managed Agents the division differs: the loop is run by the session, and the session tool runner (beta, in Python, TypeScript and Go) does no more than execute tools for that session's custom tool calls.